**Q: What data gets pulled for each peer in the initiating-coverage comps analysis?**

For every comparable company, the Task 3 valuation workflow of the initiating-coverage skill (Anthropic's financial-services repository) gathers market data first: current stock price, diluted shares outstanding, market capitalization, total debt and cash, and enterprise value (EV). Debt and cash are collected for the EV calculation. It then takes four LTM (Last Twelve Months) financials, namely revenue, EBITDA, EBIT and net income. Forward-looking figures come as NTM (Next Twelve Months) consensus estimates. Two operating measures complete the set for each peer: the revenue growth rate and the EBITDA margin.